In a spreadsheet, a developer at a shipping logistics company has logged every freight contract that Claude summarized badly. Each row holds the flawed summary and a short complaint from counsel. He plans to hand this log over as training data for a customized model.

The log marks the right cases but lacks the right contents. Fine-tuning trains Claude on a custom dataset, and for legal summarization that dataset is compiled from the problematic examples. It should contain the original legal documents alongside the corrected summaries, which is how Claude learns the behavior the team wants. For each row, then, the developer needs to attach the original freight contract and ask counsel to write the summary as it should have read. With those pairs assembled, the model can be retrained on them through Amazon Bedrock, currently the sole route for fine-tuning Claude.